**Where "Bring what you can" puts data for existing Claude Enterprise users**

"Bring what you can," chosen during a Claude Enterprise domain claim by someone who has both a personal Claude account and an existing Enterprise account, adds whatever can move to the organization's workspace. Not everything moves: custom skills, Claude Docs, Cowork tasks in the cloud, and connected apps stay in the personal account, which closes and is deleted afterward. The move is permanent. Organizations that have turned on HIPAA readiness or customer-managed encryption keys (CMEK) don't offer this option.